`request_too_large` is the error type, returned with HTTP status 413, for a request that exceeds an endpoint's size limit. On the first-party Claude API, the Messages API and the Token Counting API each accept up to 128 MB, the Batch API up to 256 MB, and the Files API up to 500 MB. Cloudflare produces this error on the first-party API, before the request gets to the API servers.